Step 3 of the use-case-triage skill in Anthropic's claude-for-legal privacy-legal plugin is the mandatory assessment check, and it opens with the activity-based federal overlay question. That question asks whether the processing touches a federally regulated data category, such as data under GLBA, HIPAA, FERPA or COPPA. Claude is told to ask it before researching regime-specific triggers, since the skill treats the federal overlay as usually the controlling framework rather than state privacy law. A yes to any overlay requires Claude to research and cite the specific provision before continuing.